**When an organization-wide MCP server block is lifted**

A HIPAA configuration places a block on an MCP server across the whole organization. If a change to tool permissions removes that block, Anthropic's Compliance API marks the entry so that it stands apart from ordinary restriction changes, which carry no such marker. The marker is the value `"reenabled"` in the `action` field of a `mcp_tool_policy_updated` activity returned by `GET /v1/compliance/activities`. Parsers should also accept `"unspecified"`, null or a missing field there.